Cabinet makers using a cut-list optimiser asked to see why boards were arranged a certain way. The C# developer added a side panel for the model's reasoning, but on Claude Opus 5.6 the panel stays blank while the cut list itself arrives normally.

Nothing is broken. The thinking display, which governs whether thinking text is returned, defaults to omitted on Fable 5/5.1/5.2, Mythos 5/5.1/5.2, Opus 4.7+ and Sonnet 5+. On those models the thinking text is empty unless the request opts in. With the Anthropic C# SDK, the opt-in goes on the adaptive thinking configuration:

```csharp
var response = await client.Messages.Create(new MessageCreateParams
{
    Model = "claude-opus-5-6",
    MaxTokens = 16000,
    Thinking = new ThinkingConfigAdaptive { Display = Display.Summarized },
    Messages = [new UserMessageParam { Content = "Fit six 40 cm shelves onto two 122 cm boards." }],
});
```

The panel can then show summarized thinking, read from each `ThinkingBlock`'s `Thinking` property.